**Worked example: a debugging session at the Claude Code prompt**

A developer wants to run several shell commands, point Claude at an untracked build file that matches a `.gitignore` pattern, and ask a single question about everything.

By default, Claude Code adds the output of a command typed with the `!` prefix to the conversation and Claude replies to it, because `respondToBashCommands` is `true`. The developer sets it to `false`, so that each command's output joins the context with no reply until they ask.

The build file is the next obstacle. `respectGitignore` defaults to `true`, which makes the `@` file picker's search skip untracked files matching `.gitignore` patterns. The picker can still suggest an ignored file, for example when the typed path starts with `./`. Since the developer needs such files often, they choose `false`, which includes them. Both keys are Booleans allowed in any settings file, so they go in `.claude/settings.local.json`:

```json
{
  "respondToBashCommands": false,
  "respectGitignore": false
}
```

While editing, the developer finds an older line, `"keybindingFlavor": "readline"`. That string key accepts `"classic"` or `"readline"`, can sit in any settings file, and is unset by default. In Claude Code v2.1.238 through v2.1.260, `"readline"` made `Ctrl+W` erase back to the previous whitespace instead of only the previous word. Since v2.1.261 the key is deprecated and has no effect, because word-editing keys in the prompt always follow readline conventions, as in Bash. The developer deletes the line, although Claude Code still accepts the key and the file would have stayed valid.